A data engineer's sandboxed crawler opens hundreds of HTTPS connections, and some start failing with `503` and `X-Proxy-Error: too-many-tunnels`. He has hit `network.tlsTerminate.maxTunnels` in Anthropic Sandbox Runtime (srt), which caps how many CONNECT tunnels are TLS-terminated at once. It is an integer from 1 to 65536, with a default of 256:

```json
{
  "network": {
    "tlsTerminate": { "maxTunnels": 512 }
  }
}
```

The refusal is recorded as a violation once per command until half the slots are free again. A tunnel holds its slot until it closes, so his idle keep-alive connections count. The slot is taken before the client's first bytes arrive, so at the cap even a non-TLS CONNECT such as SSH to a host that would be terminated is refused. Hosts in `excludeDomains` do not count.